**Cloning from a mirror or an archive instead of the default**

To have sessions pull code from a read-through mirror over HTTPS or SSH, start from an archive, or use git credentials specific to the session, the operator of a Claude Code self-hosted environment replaces the runner's own clone and fetch with a script. Self-hosted environments are a public beta for Team and Enterprise plans. The script is invoked once per repository at each session start, with resumes and requeues counting as starts. It is the lifecycle hook named `checkout`.